**Making Claude think harder in Claude Code**

When a task in Claude Code calls for deeper reasoning, rewording the prompt has a ceiling. Adding `be thorough` or `think step by step` may shift Claude a little within the setting it already has, because Claude reads those words like any other part of the message. They trigger no special mode and won't lift Claude past that setting. The setting in question is the effort level, which is the primary control over how hard Claude thinks.